**Troubleshooting: Claude API errors after changing a model ID**

*Symptom.* A developer edits the model string in an application, and Claude API requests begin to fail.

*Likely cause.* The new string was guessed or built by analogy with another model's name. The Claude API needs exact model IDs, and an incorrect one produces an API error.

*Fix.* Replace the string with an exact ID, choosing the alias if the model has one. The Models API, which serves metadata about Claude models, shows the identifier alongside the friendly name. From a shell:

```bash
curl https://api.anthropic.com/v1/models/claude-opus-4-8 \
  -H "x-api-key: $ANTHROPIC_API_KEY" \
  -H "anthropic-version: 2026-10-21"
```

The JSON reply carries `id`, `display_name`, `max_input_tokens`, `max_tokens` and `capabilities`. The equivalent lookup in the Anthropic Python SDK is:

```python
m = client.models.retrieve("claude-opus-4-8")
print(m.id, m.display_name)
```

Here `m.id` is `"claude-opus-4-8"` and `m.display_name` is `"Claude Opus 4.8"`.

*When the right ID is unknown.* List the models and read their identifiers:

```python
for m in client.models.list():
    print(m.id, m.display_name)
```

The loop iterates the page object directly, since it auto-paginates, and it leaves `.data` alone. A TypeScript codebase can follow the same procedure. The Anthropic TypeScript SDK offers `models.retrieve` and `models.list` under identical names, and its list result also paginates on its own when iterated.